The operations lead at a small trading shop is writing down what a safety layer for the team's AI agent would need to cover. His list has four lines: inspect new skills, keep a record of what is trusted, check what the agent does while it runs, and try a blockchain transaction as a dry run.

GoPlus AgentGuard, a plugin in the Claude plugin marketplace, matches that list closely. Its listing calls it an AI-agent security framework and says that it exposes MCP tools for four jobs. The first is scanning skills. The second is looking up and managing a trust registry. The third is evaluating runtime actions against policy, and the fourth is simulating Web3 transactions. Each job is offered through MCP tools, so he can map every line of his list to one part of the plugin.